**Permission modes in Claude Code**

Permission modes govern when Claude Code asks for approval before acting. The modes are Manual, which asks before file edits and shell commands; Accept edits, which allows edits and common filesystem commands without asking; Plan mode, which explores and plans without editing source files; and Auto mode, which replaces routine prompts with a background classifier that checks most actions. The mode a new session starts in depends on the Claude Code version and settings.